**Server-managed settings that need approval in Claude Code**

Server-managed settings of four kinds began requiring approval before they applied in Claude Code 2.1.251, released August 28, 2026. The four were settings that terminate sandbox TLS, settings that route sandbox traffic through your own proxy, settings that inject credentials, and settings that weaken sandbox isolation. The managed settings approval dialog was also improved in that version, so that it listed only the settings that had changed since you last approved them.